`The block is bound to a different conversation` began showing up in the logs of a smart-home assistant running Claude Opus 5.6, each time with a 400 status. The failures follow one event: a user pairs a new device, and the code rebuilds the `tools` list in the middle of the chat.

Claude Opus 5.6 has preserved thinking, so each thinking block (reasoning returned from an earlier turn) is tied to what came before it. The API runs a prefix check on that material: `system`, `tools` and every earlier message. Rebuilding `tools` alters it, the later thinking blocks fail the check, and the request can get a 400 error. Editing the system prompt or an old message has the same effect.

The remedy is to treat the conversation as append-only. New content goes at the end, and what was already sent stays as it was.